The AthenaHQ plugin for Claude, built for analyzing how brands appear across AI answer engines, lists retrieval tools whose names begin with `get_`. Among them are:

- `get_ai_search_value`
- `get_attribute_metrics`
- `get_attribute_time_series`
- `get_attributes`
- `get_brand_facts`
- `get_citation_rate_cumulative`
- `get_citation_rate_time_series`
- `get_competitor_attribute_metrics`
- `get_competitors`

Authorized AthenaHQ users work with these tools from Claude.